**Getting Claude to test a web app from VS Code**

*Question:* I'm building a front end and keep copying browser console output into the chat by hand. Can Claude in the VS Code extension look at the page and the logs itself?

*Answer:* It can, through your Chrome browser. First check that you meet the Claude in Chrome prerequisites. Then, in the prompt box of the Claude Code VS Code extension, type `@browser` followed by the task you want done. Testing a web app and reading console logs are both tasks you can hand over this way. For example:

```text
@browser go to localhost:3000 and check the console for errors
```

Swap in your own app's address. Claude opens new tabs for the work and shares your browser's login state.